**Removing the marketplace that came by default**

An admin on a Claude Team or Enterprise plan may notice a plugin marketplace that nobody in the organization added. Anthropic built it, and organizations receive it by default. When its plugins don't suit the teams, it can be taken out from the "Marketplaces" tab of Organization settings > Plugins & skills: open the menu button in its upper right corner and choose "Remove." The default marketplace is listed under the name Knowledge Work.